Hobbyists troubleshooting failed prints with a 3D-printing assistant report odd waits. Some questions show no status line at all, and others show two lines and then sit still. The app then displays "Connection stuck?", although the answer arrives later.

The app uses thinking titles, short status lines that the Claude Messages API streams during reasoning. The beta needs streaming, `thinking.display` set to `"titles"`, and the `thinking-display-titles-2026-12-01` header. Both patterns are normal: a thinking block can have several titles or none, and titles can stop before the reasoning ends.

Three changes fit this behavior:

- Show the app's own indicator until a title arrives.
- Remove the "stuck" warning that fires on a gap between titles, since a pause isn't a stall.
- Add an estimated token count to the same stream, so progress keeps showing after the titles stop.